**Which Claude API versions exist, and which should a new project use?**

The Claude API version history has three entries, each named by a date that goes in the `anthropic-version` request header:

- `2023-01-01`, the initial release
- `2023-06-01`, which changed the streaming format
- `2026-10-21`, the latest

Anthropic recommends the latest API version whenever possible, so a new project should start with `anthropic-version: 2026-10-21`. One case calls for something else: on Amazon Bedrock, `2026-10-21` is available for Claude 4.7 and later models, and earlier Claude models there should stay on the API version they use today. If you assumed `2023-06-01` was the newest, `2026-10-21` now follows it.